**Declined, killed or simply wrong**

One attempt scores 0 because the model refused on safety grounds, another because the harness killed it, and a third because the app could not do the task. Only the last says something about capability. Eval hill-climbing on a Claude-powered app therefore tags each attempt as a refusal, a harness-or-serving error, a timeout or a genuine failure, and reports refusal-zeros apart from capability-zeros. Folding them together without those failure classes is the mistake called averaging refusals into the score.